# Review: an `allowedEgressHosts` list for Claude Desktop on 3P

An administrator submits this value for `allowedEgressHosts`, the key in Claude Desktop on 3P (third-party deployments) that lists hosts for chats, tasks and Code's sandbox:

```json
"allowedEgressHosts": [
  {"host": "*.corp.com"},
  {"host": "build.corp.com:8443", "surfaces": ["code"]},
  {"host": "$packageManagers"},
  {"host": "*", "tools": ["WebFetch"]}
]
```

**First entry.** The wildcard `*.corp.com` matches subdomains only, so `corp.com` itself needs an entry of its own. With `surfaces` left out, the entry applies to both parts of the app, `claude` and `code`.

**Second entry.** A host or wildcard may end in `:port`, but Code ignores the port. Since this entry is scoped to `code`, the `:8443` narrows nothing.

**Third entry.** `$packageManagers` stands for GitHub and common package sites such as npm and PyPI. It includes `github.com`, so a command that can reach it can also send data there, with any account. Because `tools` is absent, commands can reach these sites.

**Fourth entry.** Setting `tools` to `WebFetch` opens the host to web fetch alone. With `*`, web fetch in tasks and chats opens any public page. It refuses private addresses, although behind a proxy the proxy can decide. In Code, web fetch is not limited to this list. If this limited entry stood alone with no plain entry, the rest would count as unset unless `none.invalid` were added, and older apps and terminal Claude Code would see the list as empty or unset.

**Side effect.** The built-in browser is limited by an empty list or by any plain entry other than `*`, so the plain `*.corp.com` entry limits the browser too.